**Decision guide: what each phrase triggers in Claude for Manufacturing onboarding**

The `onboarding` skill of the Claude for Manufacturing plugin can be run again after the first setup. What it does depends on what the user says.

**If shift patterns have changed, a connector has come online or a site has been added,** ask to reconfigure. Claude is instructed to show current against proposed side by side, to change only what the user confirms, and to leave unrelated configuration intact. Nothing is overwritten silently.

**If more documents have turned up,** say "here's more." Step 2, the bulk document drop, runs over the new files only. The steps that those files route to come next, each put as "confirm or correct".

**If a commercial rate has moved,** say "update our labour rate," "change our margin" or "our burden went up." Only Step 10 runs, only for the named rates, and none of Steps 1 to 9. A yes leads to a write of the `### Commercial rates` section alone. One exception applies: a rate set in the environment cannot be changed here, so Claude names it as set in the environment and points to the variable as the place where it changes.

**If a rate should be withdrawn,** say "clear our rates" or "remove the labour rate." The named rates become "not set" after the same yes, and Claude states which lines each will block afterward.

**If the aim is to approve the Plant context draft,** which is the plant's profile, give an explicit yes with the draft on screen. "Set us up," "carry on" and "use what you have" do not count, since they were said before anyone had seen it. The turn that first shows the draft ends with the ask, and the write and the config page come in a later turn.